**One copy of the key, in the header the proxy reads (TypeScript v1)**

A v1 Anthropic TypeScript client sends `apiKey` to the Claude API as `Authorization: Bearer`, and adding `X-Api-Key` for a proxy does not switch that off. To leave only the hand-set header, null out the other one:

```typescript
const client = new Anthropic({
  apiKey,
  defaultHeaders: { "X-Api-Key": apiKey, Authorization: null }
});
```

Requests from the environment work poller and worker are not covered, since those components get a separate key and skip these two defaults. For the client's other requests, the entry that stops the duplicate is `Authorization: null`.